A research support workspace is a common type of Claude project. Projects in the Claude apps are self-contained workspaces where Claude references uploaded documents across all of the chats inside them. Used for research, a project centralizes competitive reviews, user research data and customer feedback. With that material in place, Claude can help synthesize the sources, draft reports and keep recommendations consistent with one another.